The office manager at a small architecture studio, Greg, has heard that incorporated vendors can be crossed off the year-end contractor list. He wonders whether every name ending in a company suffix can simply go.

Anthropic's small-business plugin handles this more cautiously. The gotchas file of its tax-season-organizer skill says corporations are generally exempt from 1099-NEC requirements, but that S-corps and some professional corporations are exceptions. Because of those exceptions, the skill tells Claude not to exclude a vendor from the 1099 list automatically just because its name contains "Inc."

Claude is told to flag the vendor for the accountant with a note, as in this example:

> "Smith Consulting Inc. — USD 4,500. Corporations are generally exempt from 1099-NEC requirements, but confirm with your accountant (S-corps and some professional corps are exceptions)."

The vendor stays visible until the accountant has confirmed.